The Zoom Virtual Agent API has the base URL `https://api.zoom.us/v2`, according to the Virtual Agent reference in the partner-built Zoom plugin for Claude. That reference also names the canonical machine-readable description of the API, an OpenAPI JSON file hosted on Zoom's developer site:

```
Base URL:     https://api.zoom.us/v2
OpenAPI JSON: https://developers.zoom.us/api-hub/virtual-agent/methods/endpoints.json
```

Endpoint paths such as `/virtual_agent/report/surveys` are listed in the reference without the base URL in front of them.